**Why `/claude-api hillclimb` puts two gates before the first change**

Developers eager to improve a Claude-powered app may see the opening steps of `/claude-api hillclimb` as delay. The flow iterates on an app against a fixed eval, and it holds back the first round until two conditions are met. Each condition blocks a different way of wasting the effort.

The first gate is having an eval at all. Without one, a prompt change cannot be shown to help, and the work is editing and hoping. The flow stops there and sends the developer to `/claude-api build-eval`, which yields an eval script and a baseline number. Hill-climbing resumes when both exist.

The second gate is trust in the eval, and failing it is costlier than failing the first. A developer whose harness runs cleanly but measures the wrong thing sees the score rise, calls it a win and ships nothing useful, because the gain was an artifact. A hill-climb on a broken measurement is worse than no hill-climb.

Step 0.5 of the flow, titled "Prove the eval can be climbed", enforces this second gate. Its checks must pass before round 1, and each was chosen because the failure it targets has silently wrecked a run.

Step 0.5 is still not a full examination. It is the must-pass portion of a longer eval audit that covers the cases, the runner and the grader. An eval made outside `/claude-api build-eval` has not been through that audit, so it should receive the complete audit before hill-climbing, with Step 0.5 treated as the minimum.